While discussing a bug in the issue tracker of the Anthropic SDK for Rust, a backend engineer wants to paste a snippet purely as illustration, without offering it to the project. The project's Individual Contributor License Agreement v2.2 defines "submitted" broadly: any form of electronic, verbal, or written communication sent to Anthropic, PBC or its representatives. That includes, but is not limited to, electronic mailing lists, source code control systems, and issue tracking systems managed by or on behalf of the company for discussing and improving the Work, meaning the products it owns or manages. There is one exclusion. Communication that she conspicuously marks, or otherwise designates in writing, as "Not a Contribution." does not count as submitted. Placing those words prominently on her comment keeps the snippet outside the definition.